**Is it safe to grab the first content block from `ant messages create`?**

*My shell script assumes the answer is always the first item in `content`. A colleague says that's fragile, but I figured a reply is just text.*

Your colleague is right: the first content block can be a thinking block, so position doesn't identify the answer. Select by block type instead. In the Anthropic `ant` CLI, `--transform` takes a GJSON path (a query syntax for picking fields out of JSON), and `-r` (`--raw-output`) prints strings without quotes:

```sh
ant messages create --model claude-opus-5-6 --max-tokens 1024 \
  --message '{role: user, content: [{type: text, text: "Name three sorting algorithms."}]}' \
  --transform 'content.#(type=="text").text' -r
```

The path `content.#(type=="text").text` finds the block whose `type` is `text` and returns its `text` field.